A hotel group's finance pipeline fetches each month's Claude cost per property once, confirms that the rows sum to the overall total, and marks the month closed. Weeks later, a manual rerun shows a different figure for one claude.ai project.

Usage and Cost Analytics API reports by project and project tag (a label such as `cost_code` on a project) allow for this. The total for a project or a tag value in a past month can still change, even when that month's rows added up correctly. There is also no set date after which the numbers count as final, so the pipeline cannot simply wait for a cutoff.

The workable approach has two parts: store every month's report when it is pulled, then request that month again later and compare the new rows with the saved copy. These reports are in beta, for Claude Enterprise organizations with access to project tags.